**Q: Nightly shell job, `ant` CLI. How do I branch on a failed Claude API call?**

Check the exit code. When the API returns an error, the `ant` command exits with code 1, so ordinary shell conditionals work:

```bash
ant beta:agents retrieve --agent-id "$AGENT_ID" 2>error.log
if [ $? -eq 1 ]; then
  cat error.log
fi
```

The redirect of stderr matters because that is where all of the error details are written. The CLI first prints the method, the URL and the response status, and follows them with the response body. A job that saves only stdout will miss those details.